At a studio with a mix of Windows, Mac and Linux workstations, an administrator shows a one-line notice above Claude's message box, printed by a small program. He has been struggling to make a single program suit all three systems.

That line comes from `sessionStatusLine`, a setting for third-party (3P) deployments of Claude Desktop. Version v4.16336.0 (2026-11-03) added `platformOverrides` to it, which runs a different status line program on Windows, macOS or Linux. He can therefore keep a separate program for each operating system.

Timing matters here. A version of Claude Desktop older than v4.16336.0 rejects the whole `sessionStatusLine` setting when `platformOverrides` is present and shows no status line at all. He should confirm that every device is updated first and add `platformOverrides` only then.